The docx skill is a sample SKILL.md file (custom instructions that extend Claude for a specific task) printed in Anthropic's November 19, 2025 article "How to create Skills: Key steps, limitations, and examples". For editing an existing Word document, it gives Claude four steps. First, Claude reads the reference file `ooxml.md`, about 600 lines, in full. Second, it unpacks the document into its XML files. Third, it creates and runs a Python script that uses the Document library, a Python library for OOXML manipulation. Fourth, it packs the final document back into a .docx file.